Three AWS SSM parameters carry the state that the agent in Anthropic's archived riv2025-long-horizon-coding-agent-demo reads and writes:

- `/claude-code/current-issue` holds the number of the GitHub issue currently being built.
- `/claude-code/session-id` holds the ID of the active session.
- `/claude-code/infra/deploy-state` holds the deployment status JSON that comes from the CDK workflow.

These parameters form one part of the interface of the harness, the codebase that runs the agent.